**Checking which context management strategies a Claude model supports**

Three context management strategies are reported separately by the Claude Models API: `compact_20260112`, `clear_tool_uses_20250919` and `clear_thinking_20251015`. Support for each one is given as a `CapabilitySupport` object (an object with the single boolean field `supported`), and any of the three fields can be null, so code that reads them has to allow for that. These fields, along with a `supported` boolean of its own, make up the object called `ContextManagementCapability`.

```
compact_20260112: CapabilitySupport or null
clear_tool_uses_20250919: CapabilitySupport or null
clear_thinking_20251015: CapabilitySupport or null
```